**Q: I'm new to the regulatory-legal plugin in anthropics/claude-for-legal. I assumed every `matter.md` file starts with the same fixed header for everyone. Is that so?**

No. In the matter-workspace skill's template for `matter.md`, the file that describes one client matter, the opening work-product header differs by the user's role. It follows `## Outputs` in the plugin config, and the template refers to `## Who's using this` in the practice-level CLAUDE.md for the role. After the header come the title and four fields:

```markdown
# Matter: [Client] — [short description]

**Slug:** [slug]
**Opened:** [YYYY-MM-DD]
**Status:** active
**Confidentiality:** [standard / heightened / clean-team]
```

These record the matter's slug (its short name), the date it was opened, its status as active, and one of three confidentiality levels: standard, heightened or clean-team.